**Our commerce agent isn't written in Python. Does that mean `/review-commerce-agent` can't convert rows for us?**

It can. The language changes how a row's module arrives. When the commerce-builder plugin's `/review-commerce-agent` command converts a row of its conversion table for a Python agent, it imports that row's module from the anthropics/commerce-agents reference package and retires the agent's own module. For an agent in another language, the module is ported under the same name, following what the plugin's `/scaffold-commerce-agent` command lays out. So a Python team ends up using the reference code directly, and your team gets a port that keeps the reference module's name.